Timing tells you which repair to make when a cloud access check fails in the Verification Portal for Claude Platform. Were you linking a new account? The cloud can need a minute to apply your setup, so wait that long before clicking **Try again**. Were you refreshing one that was linked earlier? Grant access once more, knowing that the link holds in the meantime. Both cases display the same text, “Couldn’t verify access”.